It is Monday morning, and Tomás, an account coordinator at a small agency, has to brief his manager on a client's television ads. He has Vibe.co, a self-serve streaming TV platform, connected to Claude, but he is unsure how to phrase a request for results.

Vibe.co's listing on the Claude marketplace supplies three example questions, all in ordinary language:

"How did my campaigns do last week, and what's driving my CPA?"

"Which channels and creatives are bringing in the most purchases?"

"Which campaigns haven't spent in the last 7 days?"

CPA means cost per acquisition, and creatives are the ads themselves. The first question gives Tomás last week's overview along with what lies behind the cost figure. The second tells him where purchases are coming from. The third finds campaigns that have gone a week without spending.